**Q: After upgrading the Claude Agent SDK for TypeScript, my import of `unstable_v2_createSession` fails. Did it get renamed?**

It was removed. Version 0.3.142 of the Claude Agent SDK for TypeScript dropped the whole v2 session API as a breaking change: `unstable_v2_createSession`, `unstable_v2_resumeSession`, `unstable_v2_prompt`, `SDKSession` and `SDKSessionOptions`. That API had been deprecated since version 0.2.133.

The replacement is `query()`, which covers both jobs the v2 API did. For a multi-turn conversation, pass `query()` an `AsyncIterable<SDKUserMessage>`, an async stream of user messages. To continue an existing session, pass `options.resume` to `query()`. Code that still references any of the five removed names needs to move to one of these two patterns to work on 0.3.142 or later.